**Can I enable the Compliance API now and fetch last week's local session transcript?**

*Claude Enterprise admin here. A teammate had a useful local session last week and we'd like the transcript, but the Compliance API was off then. If I turn it on today, can I pull it?*

No. In a Claude Enterprise organization, local session transcript content isn't captured while the Compliance API is off, so last week's content was never captured and can't be recovered. Switching the **Compliance API** toggle on restarts capture from that point forward, without reaching back. For sessions captured after that, a Compliance Access Key with the `read:compliance_user_data` scope lists the sessions and retrieves their transcripts. Leaving the Compliance API on avoids further gaps.